**Claude Code login: accepted account types**

Claude Code accepts four kinds of account at login:

* Claude Pro, Max, Ultra, Team or Enterprise, which is the recommended option.
* Claude Console, which gives API access with pre-paid credits.
* An enterprise cloud provider: Amazon Bedrock, Google Cloud's Agent Platform or Microsoft Foundry.
* A self-hosted Claude apps gateway, if the user's organization runs one.

Any one of them is sufficient.